Writing a Claude Code plugin agent by hand ends with a file saved as `agents/agent-name.md`, and six decisions come before that. The author picks an identifier, writes a description with examples, selects a model (`inherit` in the usual case), chooses a color that identifies the agent visually, defines tools only when restricting access, and composes the system prompt. Counting the save, these seven steps make up what the plugin-dev toolkit's agent-development skill calls manual creation.